To give agents in Claude Tag their own short-lived credentials instead of a shared API key, an organization starts by opening Admin settings > Claude Tag > Federated agent access and connecting its OAuth authorization server there. That connection is the first step in using Workload Authorization Grant (WAG), which Anthropic made available for Claude Tag as a public beta in its December 8, 2026 changelog entry.